**Does `--remove-session-state` wipe everything a session leaves behind?**

*I've run runner fleets for a while and want automatic cleanup on persistent disks. Can I count on this flag to leave nothing?*

Not everything, and not always. Starting a Claude Code self-hosted runner (public beta on Team and Enterprise plans) with `--remove-session-state` makes it delete each session's per-session directories, the entries under `<base-dir>/_sessions/`, as the session ends. The deletion is best-effort: if the runner is killed before its cleanup runs, those directories stay. Two things stay regardless of the flag: the canonical clone of the repository, and files a session wrote elsewhere on the host, such as in the temporary directory. The flag limits accumulation on a reused disk but doesn't return the host to a fresh state.